**Surely the Claude Console app only needs the `claude.api` scope? I want the tightest allowlist possible for Claude Models on Google Cloud (Anthropic managed).**

That scope alone isn't enough. When you allow the Claude Console app in the Google Admin console and choose **Specific Google data** under **Access to Google data**, the app can request only the scopes that you specify. Specify all three:

```text
openid
email
https://www.googleapis.com/auth/claude.api
```

The `email` scope is also written `https://www.googleapis.com/auth/userinfo.email`, so both spellings refer to the same scope. These three are the only scopes that the Claude Console for Claude Models on Google Cloud (Anthropic managed) requests.